Because competitors ship weekly, a teardown that never changes goes stale quickly. Product leadership is better served by one link whose scorecard gets refreshed when the team re-runs its audit skill or puts that skill on a schedule. In Claude Cowork, a user gets that link by asking Claude to publish the scorecard as an artifact, and the request can call for a "what changed since last quarter" note kept at the top.